An application might switch to terse replies and change effort at the same moment, producing two adjacent system entries in a Claude API request:

```
{"role": "user", "content": "..."},
{"role": "system", "content": "Terse mode enabled - keep responses under 40 words."},
{"role": "system", "content": [], "output_config": {"effort": ...}}
```

Adjacency removes the freedom that the empty-content entry has by itself. Both are now bound by the placement rules: not `messages[0]`, after a user turn (or an assistant turn ending in server-tool use), and either final or followed by an assistant turn. The second entry is per-message effort, beta `mid-conversation-output-config-2026-07-01`.